Each month, a real-estate newsletter tool consumes about 10 million input tokens and 2 million output tokens. Its solo founder wants to know what five Claude models would charge, and whether a cheaper one means less room for long market reports.

| Model | Base input / output per million tokens | Monthly cost |
| :-- | :-- | :-- |
| Claude Fable 5.2 | $8 / $40 | $160 |
| Claude Opus 4.7 (legacy) | $5 / $25 | $100 |
| Claude Opus 5.6 | $4 / $20 | $80 |
| Claude Sonnet 5.6 | $2 / $10 | $40 |
| Claude Haiku 5.5 | From $0.10 / $0.50 | From $2 |

Size limits do not separate them. All five have a 1M-token context window and a 128K-token max output on the synchronous Messages API. Claude Haiku 5.5's figures are starting prices, so the founder should treat $2 as a minimum. The current Claude Opus 5.6 costs less than the legacy Claude Opus 4.7.